Twelve skills for Mailchimp work are packaged together in one Claude marketplace plugin. The areas they address run from audience and consent and segmentation through email campaigns, automation flows, ecommerce and experiments to reporting and deliverability, along with Marketing API planning that is read-only. The marketplace lists this 12-skill bundle under the name Mailchimp Skills – Automations.app.